A 3D-printing troubleshooting bot on Claude Haiku 5.5 has three fixes in different states: one merged, one only sketched, one that could change answer quality. All three target edits to earlier turns that invalidate Claude's thinking blocks on the Claude API. The developer's summary says "mostly done", which tells reviewers nothing.

The "Changes" section of a preserved-thinking migration report replaces that phrase with one diff per cause, numbered in the order of application. Every diff gives the break share (the share of conversations with a break) before and after, and carries one label:

1. The merged fix is *applied and measured*.
2. The sketched fix is *proposed*, with its expected effect.
3. The behavior-affecting fix with no eval is *needs an eval*.

Two causes never share a diff, so each movement in break share belongs to one change.